**Starting the C# weather server so it listens on standard input/output**

Standard input/output is where the C# weather server from the Model Context Protocol (MCP) tutorial waits for incoming requests. That server is a .NET console project, requiring the .NET 10 SDK or higher, which offers weather alert and forecast tools. After the code is written, one command launches it and begins that listening:

```bash
dotnet run
```